Archiving, starring, changing read status and managing labels are the ways a listener in Anthropic's Email Agent Demo can act on a message. Labels need two arguments, as in `context.addLabel(emailId, "label-name")` and `context.removeLabel(emailId, "label-name")`. An email ID alone is enough for `archiveEmail`, for the pair `starEmail` and `unstarEmail`, and for the pair `markAsRead` and `markAsUnread`. All seven are methods of `ListenerContext`.